**Is the body of an Agent Skill's `SKILL.md` a special format, or can I drop in sample code and point to other files?**

It is Markdown, so headings, code examples and links to bundled files can all sit together. This is the body of a PDF processing Skill:

````markdown
# PDF Processing

## Quick start

Use pdfplumber to extract text from PDFs:

```python
import pdfplumber

with pdfplumber.open("document.pdf") as pdf:
    text = pdf.pages[0].extract_text()
```

For advanced form filling, see [FORMS.md](FORMS.md).
````

The quick start gives Claude a Python snippet that uses `pdfplumber` for text extraction. Its last line defers the form-filling detail to `FORMS.md`, a separate file in the Skill's directory that Claude reads with bash when the task needs it.